**Who a customer contacts when bucket setup fails**

If a setup step fails for your customer, you are the party they report it to. Their share of the job is narrow: the steps done in Google Cloud, carried out with the file and `terraform` commands you provided, and nothing beyond that. Everything else in the procedure stays with your organization. This is the division of labor for a customer's own Google Cloud Storage bucket in Enterprise Frontier Safeguards (EFS) on Claude Platform.